**Q: I assumed Claude Code's `hook_execution_start` telemetry only covered tool hooks like `PreToolUse`. Will it fire for my `SessionStart` and `Stop` hooks too?**

Yes, both are covered. Claude Code logs the `claude_code.hook_execution_start` OpenTelemetry event when one or more hooks begin running for any of these hook events:

* Tool calls: `PreToolUse`, `PostToolUse`, `PostToolUseFailure`, `PostToolBatch`, `PermissionRequest`, `PermissionDenied`
* Prompts and turns: `UserPromptSubmit`, `UserPromptExpansion`, `PreSkillShellCommand`, `Stop`
* Subagents and tasks: `SubagentStart`, `SubagentStop`, `TaskCreated`, `TaskCompleted`, `TeammateIdle`
* Sessions and models: `SessionStart`, `Setup`, `PreModelSwitch`, `PostModelSwitch`

To isolate one of them in your backend, filter on the event's `hook_event` attribute, which holds the hook event type.